Stripe test mode is worth considering as the first thing to connect when an admin sets up the Claude Tag Stripe connector. Starting there is a suggestion rather than a requirement. It accompanies the main advice about the credential, which is to give Claude a restricted key with read-only resource permissions instead of the Stripe account's full secret key.